**About a minute to save Claude Code background sessions**

On macOS and Linux, Claude Code background sessions have roughly one minute to live after the service hosting them goes away, for instance because something outside Claude Code ended its process. That service is the supervisor, and the sessions keep running if a new one connects in time. Opening agent view, a research preview feature, from your shell launches one:

```bash
claude agents
```